Exposing another crate's type would bind the major version of the Anthropic SDK for Rust to that crate's, so such additions to the public API are always deliberate. The SDK's own public types implement `Debug`, plus `Clone`, `Send` and `Sync` when possible, and returned futures are `Send`. Leaving room for later optional parameters is why each method has a single params argument. Uploads and other non-JSON bodies accept it as `Params` or `impl Into<Params>`; the usual form, which avoids cloning params that are merely read, is `impl IntoParams<Params>`.